**Once I start using `wag` credentials, I assume every API call to my self-hosted Claude Managed Agents server has to carry `self-hosted-2026-12-01`. Should I add it everywhere?**

That isn't required. When you give an agent access through workload authorization grants, the beta feature that gets each agent its own OAuth access token for an MCP server, just one request needs the `self-hosted-2026-12-01` beta: the one that creates the `wag` credential in a vault. On that call, the header names two betas:

```
anthropic-beta: managed-agents-2026-04-01,self-hosted-2026-12-01
```

The remaining requests involved in giving the agent access don't need that second value for grants to work, so you can set it on the credential request alone.